A developer who wants Claude to work through a debugging, analysis or agent task before replying does not have to pick a special reasoning model. All Claude models can do this preliminary work, which Claude keeps apart from the final answer. The capability is called thinking. No Claude model lacks it, so the choice of model decides how thinking is configured, such as its default, and does not decide whether thinking exists.